Priya maintains an internal tool server for a logistics company and is writing up how it should report bad input. A colleague has sent her an accepted design proposal and told her to copy the rules from it.

That document is SEP-1303, "Input Validation Errors as Tool Execution Errors", a Standards Track proposal for the Model Context Protocol (MCP). It was created on 2025-08-05 by @fredericbarthelet and has reached Final status. A Final proposal like this one is preserved as a historical record of the design as it was accepted, and protocol changes made after finalization do not appear in it.

Priya can read SEP-1303 to understand the reasoning behind the design. For the requirements her server must meet, she should consult the current MCP specification and its changelog, which are authoritative.